**I suspect I swapped the credentials for our two customer workspaces. Quick way to tell?**

Read the `anthropic-workspace-id` response header. On the Claude API, send one request through each of the workspaces that you set up to separate zero data retention (ZDR) traffic from 30-day retention traffic. For each response, check that the header's value matches the ID of the workspace you meant to use.

The model matters for this test. Until ZDR access is on for your organization, use a model that doesn't require data retention. The header check verifies routing; an organization admin confirms the retention settings separately on the Claude Console's Data retention page.